A consultant's solo practice is joining a larger firm, and his personal Claude account is about to be folded into the firm's organization. He expects the client-report workflows he built to come along. They won't: custom skills, the workflows you create or upload to Claude yourself, don't move when a personal account migrates to a Team or Enterprise organization. He should download any he wants to keep before migrating.

Saving a copy takes two steps per skill:

1. Find the skill in the skills list and click it to view its details.
2. Click the "..." button next to the toggle and select "Download."

The same steps work whenever someone wants a copy of a custom skill they created or uploaded.